MCP skills in Claude Code, meaning skills that an MCP server provides alongside its tools, work in the VS Code extension, in local sessions started in the Desktop app, and in a terminal, including in JetBrains IDEs. They also work in cloud sessions started at claude.ai/code or in the Desktop or mobile app. Other cloud sessions are unsupported: those started with `claude --cloud` or from Slack, scheduled tasks, claude.ai project threads, and self-hosted environments.